A spreadsheet updated by hand is how the owner of a music-lesson scheduler tracks which Claude accounts are still tied to the app, and it has drifted out of date.

The Claude Console already lists these links, which signing in with Claude (beta) calls sign-in connections. Viewing them takes the Admin role. The owner opens the app from the OAuth apps page at platform.claude.com/customers/oauth-apps and goes to the **Overview** tab. Its **Linked customers** section shows active connections of every type, and sign-in connections are the ones with the type `individual`.

One limit matters for replacing the spreadsheet: a sign-in connection's row doesn't name the user. The list shows which links are active, but tying a row to a particular student means getting the Connection ID from the app's **User events** tab.